**Q: Claude Code says `installed_plugins.json` holds a record this version "cannot read". Is my file corrupted, and am I about to lose that plugin's record?**

The named record isn't malformed JSON, and it won't be lost. The message `installed_plugins.json holds a record under "<id>" that this version of Claude Code cannot read` means the entry is valid JSON stored under a valid plugin id, but its fields don't parse for the version you're running. The likeliest explanation is that a different Claude Code version wrote it, perhaps a newer one.

`installed_plugins.json` is the file that holds Claude Code's plugin install records. For as long as the unreadable record stays in it, your current version doesn't rewrite the file, which keeps the record intact. The first thing to try is updating with `claude update`.